During the research preview, organizations that ran MCP tunnels for Claude Enterprise on Kubernetes could install them from Helm chart 2, and that chart is called `mcp-tunnel`. The name matters during a migration, because the old install's chart must never be changed: with Argo CD or `helm template`, nothing stops chart 3 from replacing it. A research preview tunnel in claude.ai keeps working, so a team can leave the chart 2 `mcp-tunnel` install running, set up a replacement tunnel beside it, move members to new connectors, and only then stop the old install.